It is late on a weeknight and Yuki Sithole, who is building a small app with Claude for her tutoring business, has hit an error she cannot explain. She wants to ask someone who might answer right away. The Claude Discord is the online space Anthropic points builders to for this. It offers real-time help, project sharing, and active discussions with thousands of developers. Yuki can post her question there, and once the app works she can share it in the same place. The Discord is part of the Claude Community, which Anthropic describes as a way to connect with other builders online to learn and share.